**Decision guide: how to phrase a request to the LogRocket plugin for Claude Code**

The LogRocket plugin in the Claude plugin marketplace lets Claude Code answer natural language questions about LogRocket session replays, metrics, issues and user behavior. It is used by asking Claude naturally about LogRocket data, and the best phrasing depends on the goal.

**If you need to know which LogRocket resources you have,** the plugin's discovery tools, `list_organizations` and `list_projects`, serve that purpose.

**If the investigation is open-ended,** ask in natural language. The marketplace listing says that the plugin will then route the request to the right tool. One of its tools, `use_logrocket`, exists for broad natural language queries. A wide question from the listing's examples is "What are the top issues affecting users this week?"

**If the debugging is targeted,** the listing advises being specific about URLs, user identifiers, time ranges and custom events, because this gives more precise results. Compare the wide question above with this example, which names a page and a time range: "Find sessions where users hit errors on the checkout page in the last 24 hours". Another example names a behavior and a form: "Show me sessions with rage clicks on the signup form".

**If you want analytics,** the `build_metric` tool queries LogRocket analytics data directly. The listing's example prompt supplies both a URL path and a period: "Build a metric showing page load times for /dashboard over the past month".